# Design note: where to place guardrails in Claude Code after December 2026

Claude Code 2.1.354 (December 21, 2026) and 2.1.358 (December 24, 2026) shifted which mechanism suits which check.

## Structured output
Version 2.1.353 had let `SubagentStop` hooks block structured output and read it in `last_assistant_message`. Version 2.1.354 withdrew both abilities. A check on structured output belongs in a `PreToolUse` hook on `StructuredOutput`.

## Hooks that call an MCP server
An `mcp_tool` hook used to block when its server restarted or its connection kept dropping. From 2.1.354 it retried in those cases. Two consequences shape a design. The hook may run twice, so a tool that records or sends something can do so twice. And a hook meant to stop an action when it can't complete needs an explicit setting to block if the retry fails:

```json
"onFailure": "block"
```

## Rewriting tool output
Managed `PostToolUse` hooks may rewrite a tool's output, but 2.1.354 made a failed call remain an error after the rewrite. No design should count on such a hook to turn a failure into a success.

## File access from the sandbox
The `sandbox.filesystem.ask` setting, new in 2.1.354, names paths that sandboxed commands cannot open until the user allows them on a prompt. It fits paths where a person should decide case by case.

## Deletions on Windows
In 2.1.358, auto mode on Windows was improved for an `rm` in Git Bash whose target isn't written out, for example:

```bash
cd out && rm -rf *
```

Auto mode began checking such a command instead of asking or refusing, so a prompt is no longer something to rely on there.